**Handover note: cost review of our Managed Agents report builder**

*Status.* The Usage and Cost Analytics API reads are done, narrowed with `products[]` set to `managed_agents_api`. They give totals, but structural facts such as loop depth or what gets inlined never appear in a usage report, so the code review below is still required.

*Do this before editing anything.* The agent uses dynamic workflows: it writes a workflow itself, and that workflow starts the agents of each run. Those started agents spend tokens. Changing the agent or our application code without reading the workflow means changing something we have not inspected. Reading it is a paid model call, so I have requested approval for that spend and have not yet run it.

*Findings so far from the code.*

- The full style manual is inlined into every request.
- Uploaded PDFs and chart images enter the context at full size.
- The loop runs many turns deep, and bulky tool results from early turns remain in the context for later ones.

*Open item: model and effort.* The Claude model we use is a generation behind the current one in its tier. That goes in the report as a cost finding, since moving up is itself a way to reduce spend. I found no record that anyone swept the model choice or the `effort` level against an eval (a scored set of our own tasks). Please ask the original authors, and mark both choices as untested if they confirm that no sweep was run.